`tool_choice`, `model`, `thinking`, `context_management` and `output_config` are locked for the life of a message thread, the Claude Messages API beta that stores a conversation briefly on the server. Also locked are top-level `cache_control`, the set of `anthropic-beta` values, the `skills` in `container`, and `mcp_servers` apart from each server's authorization token. Each keeps the same value on every request. Altering one produces a 400 `thread_fingerprint_mismatch` that names the fields involved. The new value can be adopted by starting another thread, using a create request that contains the full conversation.